nCino Mortgage LO MCP, a plugin in the Claude marketplace that lets loan officers manage their nCino mortgage pipeline from Claude, includes two tools whose names contain `aus`. One is `ncino_mortgage_run_aus` and the other is `ncino_mortgage_fetch_aus_history`. Its listing gives these names without spelling out the abbreviation AUS. They sit alongside the plugin's tools for loans, loan applications, borrowers and partners.